**Can the MCP tunnel stack reach Anthropic through our corporate proxy, or is that what `mcp-proxy` already does?**

*Our network blocks direct outbound traffic. I saw a component called `mcp-proxy` in the Claude Enterprise MCP tunnel stack and assumed it handles egress.*

Those are two different proxies. `mcp-proxy` is the tunnel stack's own proxy, and your network's HTTP forward proxy is separate from it.

You can use the corporate one. Two parts of the Claude Enterprise MCP tunnel stack, the setup component and the tunnel client, are able to make their connections to Anthropic through an HTTP forward proxy on your network. This also works when the forward proxy intercepts TLS.